**Q: Read tools on the commerce-agents merchant MCP server? Full list, please.**

The merchant-mcp-server in anthropics/commerce-agents serves ten. Six of them also record something for later use, mostly provenance, which the write tools require:

- `get_business_snapshot` and `query_metrics` record the values that `present_metrics` resolves.
- `get_campaign_performance` records campaign provenance.
- `search_listings` records listing provenance.
- `get_listing` records provenance and the full-record read that an edit needs.
- `get_pending_changes` records change provenance.

The other four are listed simply as reads: `get_inventory_alerts`, `get_order_issues`, `get_pricing_context` and `recall_memories`. A hosted merchant agent on Managed Agents calls all of these over MCP.